**Add Federation Rule Workspace and List Federation Rule Workspaces**

Add Federation Rule Workspace is the Claude API endpoint that adds a workspace to a workload identity federation rule, using `POST`. List Federation Rule Workspaces returns the workspaces of a rule, using `GET` on the same path.

```
POST /v1/organizations/federation_rules/{federation_rule_id}/workspaces
GET /v1/organizations/federation_rules/{federation_rule_id}/workspaces
```

Both endpoints require an OAuth access token with the `org:admin` scope and do not accept Admin API keys.